Lower resolution times, lower support costs and higher customer satisfaction together make up one of three outcomes that Anthropic promises support teams. A second outcome is personalized replies that work in any language and across any channel, and a third is faster help for customers through intelligent conversation routing. Anthropic ties all three to Claude on its customer support solutions page.